After a product line was discontinued, a data engineer at an appliance maker deleted the large collection of notes an agent had accumulated on the Claude API platform. His cleanup script wants to mark the task finished the moment the deletion is logged.

The Claude Compliance API activity feed records the deletion of an agent memory store as `platform_memory_store_deleted`, which he can list through `GET /v1/compliance/activities`:

```http
GET /v1/compliance/activities?activity_types[]=platform_memory_store_deleted
```

One caveat affects his script. For very large stores, removal of the memory content may complete asynchronously. The activity tells him that the store was deleted, but for a very large store he shouldn't treat it as proof that all of the content is already gone. Archiving is a different event, `platform_memory_store_archived`.